The Delete chat compliance endpoint of the Claude API, `DELETE /v1/compliance/apps/chats/{claude_chat_id}`, lists two request headers. One is `anthropic-version`, a string that is not marked optional. The other is `x-api-key`, also a string, which is optional. The endpoint itself permanently deletes a chat with its associated messages and files, an operation that cannot be undone.